A release-notes generator has an agent that already lists the GitHub and Linear servers it should talk to, and the logins are stored, but the developer can't see how a given run gets them or knows which login goes where. In Claude Managed Agents, credentials for MCP (Model Context Protocol) servers live in vaults, Anthropic-managed credential stores, and a vault is attached through `vault_ids` when the session is created:

```json
{
  "agent": "agent_abc123",
  "environment_id": "env_abc123",
  "vault_ids": ["vlt_abc123"]
}
```

No mapping from credential to server name is needed. Each vault credential is tied to one MCP server URL, and Anthropic matches credentials to servers by URL. For this product, the Linear credential is tied to the URL that the agent declares for Linear, and the GitHub credential to the one declared for GitHub.